`ant`, the Anthropic CLI, is the recommended tool for defining, configuring and debugging agents and environments on the Claude API. This is control-plane work: the resources are relatively static, so they are stored as files in the project repository under `agents/`, `environments/` and `claude-lock.json`. One command syncs those files, and it can be typed by a developer or run as a CI step:

```sh
ant apply
```

Sessions and events, which are dynamic, are driven from application code through an SDK instead.